**Scoped Bash deny rules in Claude Code**

A scoped deny rule blocks particular commands and leaves Claude the Bash tool. Put it in place of the bare `Bash` entry, in the same settings file or flag:

```text
Bash(git push *)
```

On Windows with Git Bash installed, where a bare `Bash` deny also turns off the PowerShell tool, this swap doesn't enable PowerShell. That tool stays off until you also set `CLAUDE_CODE_USE_POWERSHELL_TOOL=1` or add a scoped `PowerShell` permission rule.